A team running a language-tutoring chat app on Claude Fable 5.1 has two problems and time to fix one. A date in the system prompt is re-rendered on every request, and long lessons get their oldest turns cut off. One lesson lost a great deal of reasoning to the cutting, so a developer wants to label that conversation critical.

On the Claude API, preserved thinking ties each `thinking` block to the system prompt, tools and messages before it, so both edits invalidate earlier reasoning. When migrating, a severity tier describes the cause of an edit and is never assigned to a single conversation. The re-rendered date is tier 1 (accidental), and rolling truncation is tier 3 (recurring). The team ranks causes by tier first. Within a tier, for example if an SDK round trip also altered messages (tier 1), the causes are ordered by how much reasoning each one loses.